A freelance developer clearing out old browser bookmarks finds a link to the GitHub page where she once browsed add-ons that other users had built for Claude's tools. She wants to know whether the link is still worth keeping.

The link points to anthropics/claude-plugins-community, the repository that holds community-contributed plugins for Claude Cowork and Claude Code. It has little future as a bookmark, because the README opens with a warning: "This repository is deprecated." The repository will be archived and then deleted. The same warning sends readers to claude.ai/plugins to find plugins, so she can replace the GitHub bookmark with that address.